# Refresh or Turn On Access? Two Actions for an Already Linked Cloud Account

After an organization links a cloud account to Anthropic, meaning that it has proved it administers the account, the Verification Portal offers two follow-up actions that are easy to confuse.

| | Refresh | Turn on access levels |
| --- | --- | --- |
| Purpose | Verifies the account again and links its new Claude Platform organization to yours | Enables Cyber Verification Program access levels on one account |
| When | You set up Claude Models on Google Cloud (Anthropic managed) or Claude Platform on AWS after linking | Your organization is approved for the program |
| Where | **Linked accounts** page: open the account, click **Refresh** | **Access on linked accounts**, on the program's page |
| Applies to | AWS accounts and Google Cloud projects linked with the standard "Link a cloud account" steps | Each linked AWS account or Google Cloud project |

A refresh creates a link that you can't reverse yourself. Before clicking, check for reasons to wait, exactly as you would ahead of a first-time link. If the button is missing, the account is either an Azure subscription or one that was linked some other way.

Turning on access levels has different cautions. The portal can request billing details before it proceeds, and the account may not reflect the change right away. Enterprise Frontier Safeguards (EFS) changes the procedure on some platforms, so an organization with EFS should read how the Cyber Verification Program works with EFS before it enables anything.